**Q: Is Claude Code's scratchpad folder a safe place for files I want to keep? I've been treating it like an output directory.**

Treat it as temporary, because the scratchpad folder can be cleared. For that reason, Claude Code 2.1.325 (November 13, 2026) changed Claude's instructions so that files you will want are kept out of the temporary scratchpad. If something you care about is sitting there, whether from an earlier session or because you put it there yourself, move it to another location, since anything left in that folder may be lost when it is cleared.